# Review: a runbook for Claude Code in non-interactive mode

A teammate proposed three commands to send to Claude Code in non-interactive mode, which is the mode selected with `-p`. The draft, with the author's notes:

```
/model            # pick the team's model from the picker and keep it as default
/mcp              # open the server list
/import codex     # finish importing Codex configuration
```

**Line 1, `/model`.** The note describes interactive behavior. In an interactive session, `/model [model]` switches the AI model and saves it as the default for new sessions. With no argument it opens a picker, where `s` on a row limits the switch to the current session and the left/right arrows adjust effort level for models that support it. With `-p`, pass a model argument, as in `/model <model>`. That choice is not saved as the default, and it requires Claude Code v2.1.205 or later.

**Line 2, `/mcp`.** The command is fine, but the note is wrong. Under `-p`, `/mcp` with no argument prints a text summary of MCP server status. The interactive list is what appears in a normal session. To change a connection, the command takes `reconnect`, `enable`, or `disable` with a server name or `all`, and `/mcp reconnect all` retries every server that failed or needs authentication.

**Line 3, `/import codex`.** This line brings in OpenAI Codex configuration, but under `-p` it lists what it found and supplies the command that confirms the import. The runbook needs that confirmation step. Two flags are worth documenting beside it: `--dry-run` previews without writing anything, and `--yes` skips the interactive picker.